**When the default folders don't match how you work**

You may think of your files by client, by date or by the phase a project is in, while a first cleanup grouped them under default categories. You might also want code projects separated by programming language, with Python in one folder, JavaScript in another and the remainder in misc. To get either result, send a follow-up message in the Claude Desktop task where Claude organized your desktop. Tell Claude the categories you prefer and it will restructure the folders around them.